# Practice problems: routing customer traffic under Enterprise Frontier Safeguards

Each problem assumes a company that offers Enterprise Frontier Safeguards (EFS) to its customers on Claude Platform. Routing happens at two levels: the organization, and the workspace inside it.

**1. A workload's federation rule covers several workspaces. How does its token select one for Messages API requests?**
Set `workspace_id` in the federation token exchange.

**2. A service holds a credential that is valid for more than one workspace. What picks the workspace?**
The `anthropic-workspace-id` header.

**3. Another service uses a Developer API key for one workspace. What picks it there?**
The key's scope sets the workspace.

**4. A developer uses CLI sign-in. Which steps aim their requests at the right workspace?**
Sign in under a CLI profile for that workspace, then activate the profile and verify:

```bash
ant profile activate <profile>
ant auth status
```

**5. Customers' traffic includes protected health information (PHI), which must stay out of EFS. What structure is called for?**
Two organizations. Traffic with PHI remains in the current organization, which doesn't get EFS. Traffic without PHI goes to a second organization that is set to **Customer use** and is distinct from the company's internal organization.

**6. Where does that second organization come from?**
It is created or linked in the Verification Portal when the portal offers an organization for customer use. Failing that, the company asks its Anthropic account team.

**7. Which of the two organizations hosts EFS setup and customer onboarding, and when?**
The second one, after the terms are accepted.